Ask two questions when the Claude Tag API, a Claude Enterprise-only beta, refuses a call and gives no error code. Does your organization use a customer-managed encryption key (CMEK)? If so, even reading a Claude Tag Bundle's domain entries, credentials, plugins or repositories may be refused, and the Anthropic account team is the contact for the restrictions on Bundle changes. Did the call leave a Claude sandbox that has restricted network access? Then run it from outside that sandbox. Both situations return `403`.